Priya keeps her team's Claude Code plugins in a catalog folder on her laptop. After tidying that folder, she tries to test her formatter plugin by its installed name, and the command quits before running anything.

She is using `claude plugin eval`, the shell command in Claude Code v2.1.269 or later that scores a plugin against test cases. She gave it the name of a plugin installed from a marketplace she added from a local path. When no session could load the plugin from that marketplace now, the command refuses and exits with code 1:

```text
Error: formatter@my-marketplace cannot be evaluated where sessions load it: no session could load it now. Its marketplace is a folder whose catalog could not be read, or lists it no more. Check the marketplace with `claude plugin marketplace list`, or pass ./<dir> to evaluate a directory.
```

The sentence after `no session could load it now.` names what failed. Here, the folder's catalog either could not be read or no longer lists the plugin.